**Am I right that BannerWise kept gaining features after launch, on something like a monthly schedule?**

That's correct. Banner Health has continued to iterate on BannerWise, its Claude-powered enterprise AI platform, with monthly releases. The features it has added include Bedrock Knowledge Bases, document upload capabilities, a prompt library and a prompt improver. All of them were designed with the same purpose, according to Anthropic's case study on Banner Health: to let users apply the tool to new applications in hours rather than weeks.